**I've got a little ticket classifier in Python running on Claude Sonnet 5.5, and I'd love for it to just answer without reasoning first. What does the code look like?**

Use `thinking={"type": "between_tools"}`, the value that turns off up-front thinking on Claude Sonnet 5.5 at `high` effort or lower. With the Anthropic Python SDK and the Messages API:

```python
client = anthropic.Anthropic()

prompt = (
    "Classify this support ticket as billing, bug, or feature "
    "request. Reply with the label only: I was charged twice "
    "for my March invoice."
)

response = client.messages.create(
    model="claude-sonnet-5-5",
    max_tokens=1024,
    thinking={"type": "between_tools"},
    messages=[{"role": "user", "content": prompt}],
)

for block in response.content:
    if block.type == "text":
        print(block.text)
```

Read the answer from the blocks in `response.content` whose `type` is `"text"`. This request defines no tools, so only text comes back, for example `billing`. The type check stays useful if you add tools later, since progress updates arrive as thinking blocks under `"between_tools"`.